**Did Claude Opus 5.5 or Claude Opus 4.8 answer? A Python fast mode example**

One call can try `claude-opus-5-5` at fast speed, hand a refusal to `claude-opus-4-8` at standard speed, and report which of the two replied through `response.model`. The handoff happens on the client side of the Claude Python SDK. It is configured once, by giving the client a `BetaRefusalFallbackMiddleware` whose entry sets `"speed": None`.

```python
from anthropic import Anthropic, BetaRefusalFallbackMiddleware

fallback = BetaRefusalFallbackMiddleware([{"model": "claude-opus-4-8", "speed": None}])
client = Anthropic(middleware=[fallback])

response = client.beta.messages.create(
    model="claude-opus-5-5",
    max_tokens=1024,
    speed="fast",
    messages=[{"role": "user", "content": "Explain how stack canaries work."}],
)
print(response.model)
```